A low piece price can mislead a buyer in two ways. If the supplier's MOQ (minimum order quantity) exceeds the quantity break, the price does not buy that quantity, and the row is flagged. If the bid includes one-time tooling, it may cost more overall than a rival with a higher unit price. To show the second case, the supplier-quote-request skill in Claude for Manufacturing gives its comparison a First-order total column, extended price plus tooling, labelled "includes one-time tooling", whenever any bid carries tooling.